**`memory_stores.archive` in Claude Managed Agents (Python)**

`client.beta.memory_stores.archive()` archives a memory store, the beta Claude Managed Agents resource that holds agent memory across sessions. The call has two effects: the store becomes read-only, and it can no longer be attached to new sessions. Archiving goes in one direction only, and no unarchive operation exists. The Python method takes the store's ID:

```python
client.beta.memory_stores.archive(store.id)
```